**The `Anthropic` class in `llama_index.llms.anthropic`**

`Anthropic`, imported from `llama_index.llms.anthropic`, is the LlamaIndex class that makes Claude the LLM in the Claude Cookbook's ReAct agent tutorial (March 2024). The Python notebook constructs it with a `model` argument of `"claude-opus-5-5"`, which selects Claude Opus 5.5. The resulting `llm` object is later assigned to LlamaIndex's `Settings` and passed to each ReAct agent that the tutorial creates.

```python
from llama_index.llms.anthropic import Anthropic

llm = Anthropic(model="claude-opus-5-5")
```